When `ant apply .` finds `skill.md` in a directory, it takes that directory for a skill resource. The NVIDIA OpenShell self-hosted sandbox demo in anthropics/claude-quickstarts is set up with that very command, so its Claude Code walkthrough has to avoid the name. Anyone who wants the walkthrough available as a skill in every session can place a copy at `~/.claude/skills/openshell-sandbox/SKILL.md`, and it will still operate from the demo's directory. In the repository the file is called `setup-skill.md`.